**Q: My Bedrock session mounts data from S3 and I pass some first messages when I create it. If the sandbox can't start, the create call fails and I get no session, right?**

No, not for that kind of session. In Claude Managed Agents on Amazon Bedrock (beta), when a session has an `s3_mount` or `s3_object` resource, a Create Session request (POST `/anthropic/v1/sessions`) that includes `initial_events` tries to start the sandbox but does not wait for it. `initial_events` holds the events sent to the session right after it is created. Should the sandbox fail to start, the session is created anyway. A successful create response therefore does not prove the sandbox is running; in such a session, problems like a failed mount or copy are reported through `session.error` events.